**Suppose an MCP tool's error message quotes both the agent token and my vault secret word for word. What ends up in the tool result on self-hosted Claude Managed Agents?**

The token gets replaced and the secret stays. When an MCP server repeats the agent token, the short-lived JWT that names the agent, as a simple echo, the Managed Agents server puts `[agent token removed]` in its place. A secret stored in a vault gets no such treatment: it isn't removed from a tool result, even for a simple echo.

This case can arise with an `agent_token_header` entry, which sends the vault credential in `Authorization` and the token in `Agent-Identity-Token`. The MCP server receives both values, and only the token's plain echo is replaced.